**Forcing a fresh sign-in to an MCP server**

Stored tokens normally let the MCP Inspector's experimental `mcpdo` client connect silently. There are two moments at which they can be discarded. On the way out, closing a connection can wipe its tokens too, which makes the following `connect` sign in anew. On the way in, for HTTP/SSE servers only, the tokens can be cleared just before connecting, triggering a new sign-in if the server requires auth. The first uses `--clear-auth` (`-c`) and the second uses `--relogin` (`-r`):

```bash
mcpdo disconnect my-server -c
mcpdo connect my-server -r
```